Six months ago, a construction management app trained Claude on its subcontractor agreements and marked the project finished. Since then, reviewers have noticed weak summaries on agreements with clauses the training examples never covered, and they have been fixing each one by hand and moving on.

Those fixes are worth keeping. Fine-tuning, the training of Claude on a custom dataset (currently possible only through Amazon Bedrock), is not a one-time process. While Claude continues to generate summaries, a team can keep adding new examples from the cases where it underperformed, refining its capabilities further. The app's developer can record each weak case, store the original agreement with the reviewer's corrected summary, add the pair to the dataset, and fine-tune again. Repeated over time, this continuous feedback loop yields a model highly specialized for the team's legal summarization tasks.